**Q: I keep seeing "parallel tool use" mentioned for Claude's Messages API. What does it look like in the response?**

It's a single response from Claude that holds several `tool_use` blocks, where a `tool_use` block is Claude's request to run one of your tools. Each block carries its own `id`, and the response's `stop_reason` is `tool_use`. This job-site check asks for three lookups at once:

```json
{
  "role": "assistant",
  "stop_reason": "tool_use",
  "content": [
    {"type": "tool_use", "id": "toolu_01", "name": "get_project_status",
     "input": {"job_number": "MEG-2026-0142"}},
    {"type": "tool_use", "id": "toolu_02", "name": "get_site_weather",
     "input": {"site": "Riverside"}},
    {"type": "tool_use", "id": "toolu_03", "name": "get_permit_state",
     "input": {"permit_id": "P-88213"}}
  ]
}
```

The separate ids matter because each result you send back names the call it answers.